`user.message` is the event that carries a user's request to a Claude Managed Agents session (beta). It is an object with two fields in this example: `type`, set to `"user.message"`, and `content`, an array of blocks. A text block has `"type": "text"` and a `text` string. In the Python SDK, the object goes inside the `events` list passed to `client.beta.sessions.events.send`.

```python
client.beta.sessions.events.send(
    session.id,
    events=[
        {
            "type": "user.message",
            "content": [{"type": "text", "text": "Summarize the repo README"}],
        },
    ],
)
```